# Design note: upstream routing in the Claude apps gateway (Claude Code 2.1.295)

The Claude apps gateway sends inference requests to upstreams, the services behind it such as Amazon Bedrock, Vertex, Foundry or the Anthropic API. Four changes in Claude Code 2.1.295 (October 8, 2026) affected how an operator plans that routing.

**Which models go where.** Every upstream gained an optional `models` list. An upstream that has the list receives requests only for the models on it, and the rule holds during failover as well. One `*` inside an entry works as a wildcard.

**How long to wait for a stream.** The release extended `timeouts.upstream_ttfb_ms` to the Bedrock, Vertex, Foundry and other cloud upstreams. When the operator sets a value, it caps the time a stream may take to begin on that upstream. Past the cap, the request either fails over or gets a 502. This setting should be planned together with `models`, because an upstream whose list omits a model is not sent that model when another upstream is slow.

**Which model does background work.** Background requests behind the gateway moved from the session's model to Haiku 4.5. Where the gateway does not serve Haiku 4.5, they fall back to the session's model, so serving it is a choice and not a requirement.

**Where token counts come from on Bedrock.** `/context` and large file reads depend on token counts. On Amazon Bedrock the gateway began fetching them from AWS's CountTokens API, replacing a one-token model request. Using that route requires granting `bedrock:CountTokens`.